Wedding florists text their stem counts to a wholesaler, whose app passes each message to an agent. The agent checks stock, drafts quotes, and can place an order with the overnight flower auction. An auction order is final, and one was recently placed on the strength of a customer's text alone.

Claude Managed Agents, in beta, handles this with `permission_policy`, a setting on each tool that covers approval of risky actions. The recommended value for most tools is `auto`. A tool should use `always_ask` instead in two cases: its changes outside the sandbox cannot be undone, or end-user text relayed to the agent should not be enough, alone, to make it run.

The auction tool meets both conditions, although either one is sufficient, so it gets `always_ask`. On Amazon Bedrock, some security settings are unavailable or have different defaults, so check the differences there first.